**Q: Can a hook tell Claude that its rules changed mid-session? Which hook, and how do I word it? (Claude Agent SDK)**

It can. Return `additionalContext` from a `UserPromptSubmit` or `PostToolUse` hook callback. Write the text as a factual statement about the situation, for example "The workspace is now read-only".

The Agent SDK inserts that text into the conversation at the point where the hook fired. The system prompt that Claude Code recorded on the session's first request stays unchanged. That makes the hook a way to update instructions without editing `systemPrompt`, where a change by default takes effect only after the session is compacted or in a new session.